A backyard astronomy app has a tool that looks up the address of each member's sky camera feed, and that address carries an access key in its query string. The feed is online, but `claude-opus-5-6` is refused whenever it tries to read it.

The Claude API's web fetch tool rejects a URL that appears to contain a credential, such as an API key or a password, and returns the `url_not_allowed` error code. The exception is a credential that also appears in the system prompt or in the text of a user message. Appearing only in a tool result doesn't count, which is the situation here.

To let the fetch proceed, the app includes the full URL in a user message:

```json
{
  "role": "user",
  "content": "Check my camera feed: https://example.com/feed?key=abc123"
}
```